**Q: I work in a huge git repository, and Claude Code's Bash commands used to lag while it prepared the diff of what they edited. Was that ever addressed, and does it keep retrying forever?**

It was addressed, and the retries have a limit. Claude Code 2.1.333 (November 30, 2026) improved how long Bash commands wait for the Bash edit diff in very large git repositories.

The release also set a stopping point. After 8 failed tries with no quick success, Claude Code stops trying there for the session. So if the Bash edit diff stops appearing partway through a session in a very large repository, this cutoff is a likely explanation. The stop lasts for that session.